Short prompts, such as a 1,000-token set of extraction instructions, fell below the 4,096 tokens that Claude Haiku 4.5 needed for caching. After a switch to Claude Haiku 5.5, that same prompt does get cached, provided the request sets `cache_control`. The reason is a lower minimum cacheable prompt length, which on Claude Haiku 5.5 is 512 tokens. Existing requests that already set `cache_control` need no edits.